**How do I give Claude a bearer token for billing.example.com through the Claude Tag API?**

Add a credential to a bundle. The Claude Tag API (in beta, Claude Enterprise plan) takes a `POST` to the bundle's `/credentials` path with `display_name`, `allowed_hosts` and `auth`. Here `BUNDLE_ID` holds the bundle's `id` and `BILLING_API_KEY` holds the token:

```bash
curl -X POST \
  "https://api.anthropic.com/v1/organizations/claude_tag/bundles/$BUNDLE_ID/credentials" \
  -H "content-type: application/json" \
  -H "x-api-key: $ANTHROPIC_API_KEY" \
  -H "anthropic-version: 2026-10-21" \
  -H "anthropic-beta: experimental-claude-tag-2026-10-21" \
  -d @- <<EOF
{
  "display_name": "Billing API",
  "allowed_hosts": ["billing.example.com"],
  "auth": {
    "type": "bearer",
    "headers": [
      {"name": "Authorization", "value": "Bearer $BILLING_API_KEY"}
    ]
  }
}
EOF
```

Anyone who can work with Claude where the bundle applies can then have Claude use this credential, so give the token only the access that Claude needs.